Roles are split when a Claude Enterprise MCP tunnel goes live: the engineer deploys the stack with Docker Compose, an Owner adds each MCP server as a custom connector, and an organization member runs the final test. For that test, Claude has to use a tool from the connector at the member's request. Before making the request, the member must sign in by opening their connector settings in claude.ai, finding the connector and clicking **Connect**.